A key has been set up, someone attests to a security control on the Security posture page in claude.ai shortly afterward, and the written comment they save ends up under Anthropic's key rather than the organization's. The cause is timing: the organization's key had not yet taken effect at the time of saving, and such a comment stays under Anthropic's key. This delay is possible with customer-managed encryption keys (CMEK), which might not take effect immediately on setup.